**Reference: Subbly plugin tools compared by verb**

The tools of the Subbly plugin in the Claude marketplace follow a common naming pattern, with a verb first and the object it refers to afterwards. Grouping them by verb shows how the families compare.

| Verb | Tools |
|---|---|
| apply | `apply_subscription_discount`, `apply_subscription_item_discount` |
| archive | `archive_bundle`, `archive_bundle_plan`, `archive_collection`, `archive_coupon`, `archive_inventory_item`, `archive_one_time_product`, `archive_order`, `archive_plan`, `archive_subscription_product`, `archive_variant` |
| batch | `batch_bundle_items`, `batch_collection_items`, `batch_order_shipping_items`, `batch_variants` |
| cancel | `cancel_order`, `cancel_subscription` |
| change | `change_customer_balance`, `change_subscription_item_plan`, `change_subscription_item_variant`, `change_subscription_plans` |
| create | `create_address`, `create_bundle` |

Of these families, archive is the largest, with ten tools. It covers bundles, bundle plans, collections, coupons, inventory items, one-time products, orders, plans, subscription products and variants. One-time products and subscription products have separate archive tools, as do plans and bundle plans.

Subscription operations are spread over several verbs. Both apply tools name subscription discounts, three of the four change tools name subscription items or plans, and `cancel_subscription` sits beside `cancel_order`. The remaining change tool, `change_customer_balance`, names the customer's balance instead.

Some objects recur across families. Bundles appear in `create_bundle`, `batch_bundle_items`, `archive_bundle` and `archive_bundle_plan`. Orders appear in `cancel_order`, `archive_order` and `batch_order_shipping_items`. Variants are named in `batch_variants`, `archive_variant` and `change_subscription_item_variant`, while collections turn up in `batch_collection_items` and `archive_collection`.